**`anthropic.BadRequestError` on a custom tool answer**

`anthropic.BadRequestError` is what the Python SDK raises when the server refuses a custom tool answer with a 400 in a Claude Managed Agents (beta) session with dynamic workflow runs. This can happen when the answer comes after the server archived the call's thread. A loop following the runs logs the refusal and carries on. Here `result` is the tool's output as text.

```python
try:
    client.beta.sessions.events.send(
        session.id,
        events=[{
            "type": "user.custom_tool_result",
            "custom_tool_use_id": event.id,
            "content": [{"type": "text", "text": result}],
        }],
    )
except anthropic.BadRequestError as error:
    print(f"Answer to {event.name} refused: {error.message}")
```